**My manager wants the same scan done by our Claude agent once a week, unattended. What's the feature for that called?**

A deployment, in the Claude Managed Agents beta. It fires sessions on a cron schedule. You give it a required `agent` (same shapes as CreateSession), a required `environment_id`, the `initial_events` that state the task, and a `schedule` of `type: "cron"` with an `expression` and a `timezone`:

```json
{
  "name": "Weekly compliance scan",
  "agent": "agent_abc123",
  "environment_id": "env_abc123",
  "initial_events": [
    { "type": "user.message", "content": [{ "type": "text", "text": "Run the weekly compliance scan." }] }
  ],
  "schedule": {
    "type": "cron",
    "expression": "0 20 * * 5",
    "timezone": "America/New_York"
  }
}
```

In Python or TypeScript, send it with `client.beta.deployments.create`.